After three weeks of quick additions, the messaging code in Viktor's virtual job fair site is scattered across several files. He wants one place that sets everything up and clear spots for his own display logic.

The Video SDK for Web chat guide in the Zoom plugin for Claude offers an example class, `ChatManager`, built around one setup method:

```javascript
init() {
  this.chatClient = this.client.getChatClient();
  this.setupEventListeners();
  this.loadHistory();
}
```

`init()` gets the chat client, then registers listeners for `chat-on-message`, `chat-privilege-change`, `chat-file-upload-progress` and `chat-file-download-progress`, and finally loads earlier messages with `getHistory()`. It is started like this:

```javascript
const chatManager = new ChatManager(client);
chatManager.init();
```

The handlers are left for the app to override or implement. `onMessageReceived`, `onPrivilegeChange`, `onUploadProgress` and `onDownloadProgress` log to the console, with `onMessageReceived` also calling `renderMessages`. That last method is empty, so Viktor writes his rendering there.